An email address that appears in a SIEM (security information and event management) alert can be traced to the same person's actions in Claude by joining on `actor.email_address`. Other available join fields are `actor.user_id`, `actor.ip_address`, and `actor.user_agent`, plus `created_at` for timing. The objects carrying these fields are `Activity` records, which the Compliance API delivers through its Activity Feed of organization events.